**`RAW_DATA_TYPE_SHARE` in the Zoom Windows Meeting SDK**

`RAW_DATA_TYPE_SHARE` is what an application subscribes to in order to capture screen share raw data with the Zoom Windows Meeting SDK, according to the zoom-meeting-sdk-windows skill.

```
RAW_DATA_TYPE_SHARE
```

The skill adds that the application should handle dynamic resolution. Both points are covered in its Share Raw Data Capture guide, `examples/share-raw-data-capture.md`. The skill is part of the partner-built Zoom plugin in Anthropic's knowledge-work-plugins repository.